**Why does the lbo-model skill write out a formula in every sensitivity cell instead of using Excel's data table feature? And every cell in mine shows the same number, so what does that mean?**

Anthropic's lbo-model skill warns that Excel's DATA TABLE function may not work with openpyxl, the Python library it uses to generate standalone .xlsx files. Claude is told to write explicit formulas that reference the row and column headers instead. Those formulas use mixed references, where `$` locks either the column or the row: for example, `$A5` for the row input and `B$4` for the column input. Each cell of the table should show a different value. According to the skill, identical values throughout mean that the formulas aren't varying correctly.